During code review at a ticketing company, a reviewer pauses on one line. The route to the private seat-map server uses an `http://` address, yet the pull request describes the traffic from claude.ai as encrypted all the way to the server. The author points out that the connector URL begins with `https://`.

The description overstates things. In a Claude Enterprise MCP tunnel, which carries requests from claude.ai to a private Model Context Protocol (MCP) server, TLS protects each request from Anthropic as far as the proxy, `mcp-proxy`. The proxy decrypts the request and sends it to the internal URL named in the route. When that URL starts with `http://`, the final hop from proxy to MCP server is unencrypted.

Routes accept either an HTTP or an HTTPS URL. The author can point the route at an HTTPS address for the server, or correct the description.